Splitting wages expense across jobs starts from the job hours that the timesheets already record, in any business that tracks its labor by job. The cost basis depends on what the owner has supplied. An owner-provided burden rate, a loading added to wages, means allocation at fully burdened cost. With no rate supplied, raw wages are allocated and clearly marked as such. Claude follows these steps under payroll-prep, a skill in Anthropic's small-business plugin.